**Q: The answer memos Claude Cowork drafts for my data questions don't sound like ours, and I never know which parts to double-check. Any fixes?**

There is one for each problem. For style, drop an example you like into the working folder, which is the folder you point Cowork at for the task. Cowork then matches that example's structure and voice.

For review, add this to your prompt:

```
flag anything you're not confident about
```

Claude Cowork will mark the points it is unsure of, so you know where to look first when you go through the draft.